The manager of a small auto repair shop thinks last month's parts spending looks too high. He suspects a supplier bill was entered twice, and he also remembers leaving a few purchases unsorted. The monthly totals can't show him either problem.

For this kind of check, the month-end-prep skill in Anthropic's small-business plugin relies on the QuickBooks Transaction List by Date report, or an equivalent, pulled for the target month. The skill calls it the transaction register, and it holds line-item detail, including the date, type, amount, account category and vendor or customer name on each row. That detail is used for two jobs: flagging uncategorized transactions and detecting duplicates. The Profit and Loss report, which the skill also has Claude pull, gives summary figures, so the shop's repeated bill and unsorted purchases would be looked for in the register.